A graduate student in ecology has thousands of camera-trap images and a list of questions. How should the data be laid out? Where does his own Python logic go? How can he search by similarity? The Pixeltable plugin in the Claude marketplace covers each of these topics. It provides guidance on tables, computed columns, embedding indexes, user-defined functions (UDFs), tool-calling agents and integrations with AI providers. His layout question falls under tables and computed columns, which are columns filled in automatically when a row is inserted. His own logic belongs under UDFs, the functions that a user writes. Similarity search falls under embedding indexes. If he later wants a model that can call tools, the Pixeltable plugin's guidance extends to tool-calling agents as well.